At a museum that offers a Claude-powered audio guide, the person who administers the Anthropic organization has no AWS login, and the cloud engineer has no Claude Console login. Each assumes the new Amazon S3 bucket can't be connected without the other's credentials.

The work can be split between them. They are setting up customer-owned storage for Enterprise Frontier Safeguards (EFS, in beta), which stores a workspace's Sealed Safety Data in the museum's own bucket. The Organization Admin opens the **Connect storage** dialog in the Claude Console, enters the bucket's details, and stops at **Create in AWS**. He saves the setup file and its commands and sends both to the engineer, who runs them in AWS. When she reports that she has finished, he clicks **Test setup**. He keeps his copies, since the Console stops showing the file and commands after the test passes.